# Questions from an operations team inheriting a customer-owned bucket

These answers concern a Google Cloud Storage bucket used as customer-owned storage for Enterprise Frontier Safeguards (beta). The bucket holds a workspace's Sealed Safety Data and was created by the Terraform file `customer-bucket-setup-gcs.tf`, along with its Cloud KMS key, roles, and grants.

**Can we point the bucket at a different default key?**
No. Leave the default key as the file set it.

**May we disable or destroy old key versions?**
Don't do that to the key or to any version of it, and don't take away its grant to Cloud Storage. Objects would become unreadable.

**We turn on soft delete for our other buckets. Should we here?**
Leave it off. The same goes for a retention policy, object retention, a default hold, and Requester Pays. Changes to what the file created can cost you data or end Anthropic's access.

**Is an extra cleanup rule acceptable? What about relabeling?**
Adding a lifecycle rule that deletes objects is ruled out, as is turning off versioning. The file's own rules, roles, grants, and labels must not be changed or removed.

**Where do our response files go?**
Put them under `review-responses/` in the folder named after your Anthropic organization ID. They're the only exception: other than those files, don't add, change, move, or delete objects in that folder.

**Can we force Terraform to recreate a grant?**
No. Neither `terraform taint` nor `terraform apply -replace=...` should be run on a grant.

**Can we strip `prevent_destroy` from the file?**
It needs to stay in the file.